A developer productivity lead at a retailer must choose between opening Claude Code to everyone next week and spending time preparing first.

Anthropic's observations favor preparation. In its May 14, 2026 article on large codebases, it reported that the fastest-spreading rollouts had a dedicated infrastructure investment before broad access. A small team, sometimes a single person, wired up the tooling so that Claude already fit developers' workflows the first time they used it.

Two cases illustrate this. At one company, a couple of engineers built a suite of plugins (installable bundles of skills, hooks and MCP configurations) and MCPs (connections to internal tools and data) that were available on day one. At another, an entire team focused on managing AI coding tools had the infrastructure ready before the rollout began. In both, the first experience was productive rather than frustrating, and adoption spread from there.